Ping Identity SSO setup for Claude calls for administrative rights on both sides of the connection. In Claude, the required role is Owner or Primary Owner on Team and Enterprise plans, and Admin in a Console organization. In Ping, the setup needs PingOne Environment Admin access or PingFederate Admin access, depending on which product acts as the identity provider.